**Publishing edited skill files as a new version in Python**

Two things are needed to publish an update to a custom skill for Claude: the ID of the skill that was uploaded earlier and the path of the local directory holding the skill's files. With an `Anthropic` client from the Anthropic Python SDK, the ID goes in `skill_id` and the directory path goes through `files_from_dir` into `files`. The call that accepts both and records the new version is `client.skills.versions.create`.

```python
from anthropic.lib import files_from_dir

version = client.skills.versions.create(
    skill_id=skill_id,                 # the already uploaded skill
    files=files_from_dir(skill_path),  # the skill's local directory
)
```